**Stop Work on Claude Platform on AWS**

Claude Platform on AWS serves the beta Stop Work endpoint, which stops a work item in a self-hosted environment, from the host `aws-external-anthropic.$AWS_REGION.api.aws`. The curl request is signed with `--aws-sigv4` and `--user`, and it adds the headers `x-amz-security-token` and `anthropic-workspace-id`.

```bash
curl https://aws-external-anthropic.$AWS_REGION.api.aws/v1/environments/$ENVIRONMENT_ID/work/$WORK_ID/stop \
    -H 'Content-Type: application/json' \
    -H 'anthropic-version: 2026-10-21' \
    -H 'anthropic-beta: managed-agents-2026-04-01' \
    --aws-sigv4 "aws:amz:$AWS_REGION:aws-external-anthropic" \
    --user "$AWS_ACCESS_KEY_ID:$AWS_SECRET_ACCESS_KEY" \
    -H "x-amz-security-token: $AWS_SESSION_TOKEN" \
    -H "anthropic-workspace-id: $ANTHROPIC_AWS_WORKSPACE_ID" \
    -d '{}'
```